For its plugin publishing tool, a theatre company's volunteer developer sketches three separate error handlers: one for sending too fast, one for a busy service, and one for submitting too many files to be scanned. He wonders how to tell the cases apart.

One handler is enough. The Plugins API for Claude Enterprise organizations returns `429 Too Many Requests` in these cases:

- A request exceeds a rate limit.
- The service briefly has no capacity for another upload, served-version change, or validation.
- An upload comes from an organization that has exceeded its content-scan rate.

All are handled the same way: wait the number of seconds in the `retry-after` header, then retry. In this Python sketch, `send` is his own request function:

```python
import time

response = send()
while response.status_code == 429:
    time.sleep(float(response.headers["retry-after"]))
    response = send()
```